A complaint followed by silence is treated as the clearest sign of churn, meaning a customer leaving the business. When someone says what went wrong and then stops booking jobs, that pairing places them at the top of the quiet-customer list whatever they have spent. Dana R. fits the pattern at the sample company Okonkwo Mechanical, and "Dana is first regardless of value" is how the example report of Anthropic's review-reputation skill, in the small-business plugin, puts it.